**What does a sensible try/except around `client.messages.create` look like in the Python SDK for the Claude API?**

With the latest SDK version, order four branches from narrow to broad: one error code, one HTTP status, no response, and everything else.

```python
client = anthropic.Anthropic()

try:
    client.messages.create(
        model="claude-opus-5-6",
        max_tokens=1024,
        messages=[{"role": "user", "content": "Hello, Claude"}],
    )
except anthropic.EnforcedSpendLimitReachedError as e:
    print("Monthly spend cap reached:", e.api_message)
except anthropic.RateLimitError as e:
    print("Rate limited. Request ID:", e.request_id)
except anthropic.APIConnectionError:
    print("Connection failed")
except anthropic.APIStatusError as e:
    print(e.status_code, e.type, e.api_message)
```

The first branch matches only the code `enforced_spend_limit_reached`, the monthly spend cap. `RateLimitError` takes any other 429. `APIConnectionError` covers failures that produced no response, such as a timeout, and `APIStatusError` receives every remaining error response.